# Worked example: reading `org_idp_connection_updated` activities

An administrator changes two settings on an identity provider connection, and the Compliance API feed (`GET /v1/compliance/activities`) returns the activities below. They are abridged, with `actor` and other common fields left out.

```json
[
  {
    "type": "org_idp_connection_updated",
    "action": "shown_at_sign_in_changed",
    "idp_connection_id": "idpc_01Ab...",
    "display_name": "Staff login",
    "shown_at_sign_in": false
  },
  {
    "type": "org_idp_connection_updated",
    "action": "sso_restricted_to_scim_directory_members_changed",
    "idp_connection_id": "idpc_01Ab...",
    "display_name": "Staff login",
    "sso_restricted_to_scim_directory_members": true
  }
]
```

Start with `action`, which says which setting changed. Besides the two values shown, it can be `"renamed"` or `"unspecified"`. In every case `display_name` is the connection's name after the change.

The first activity has the action `shown_at_sign_in_changed`, the only action for which `shown_at_sign_in` is set. Its value describes the state after the change, so `false` means the sign-in page does not offer "Staff login".

In the second activity the action is `sso_restricted_to_scim_directory_members_changed`, and that is the only case in which `sso_restricted_to_scim_directory_members` is set. With `true`, signing in through this connection is now limited to the people its SCIM directory lists as active. The limit does not apply to primary owners or to parent organization owners.

Notice what each activity omits. The first gives no information about the SCIM restriction, and the second gives none about the sign-in page. Had the administrator renamed the connection, the activity would have shown `"action": "renamed"` with the new `display_name`, and neither boolean would have been set.